Some claims rest on one sentence of a document, while others summarize a whole paragraph. Claude can reference both when the document has been divided into sentences: it points to the lone sentence in the first case and joins a run of consecutive sentences in the second, extending to a paragraph or beyond. The size of the smallest unit it can point to is fixed by how the Claude API divided the content. That division step of the citations feature is called chunking.